**How to send a table-heavy PDF to Claude Haiku 5.5 as page images (Python)**

These steps follow the Claude Cookbook recipe "Using Haiku as a sub-agent" (March 13, 2024), which uses the Claude API through the Python `anthropic` SDK. The recipe converts PDFs to images because their tables are hard to parse with traditional PDF parsers.

1. Render the pages. The recipe's helper `pdf_to_base64_pngs(pdf_path)` uses PyMuPDF and returns a list of base64-encoded PNG strings, one per page.
2. Wrap each string in an image content block whose `source` has the type `base64` and the media type `image/png`.
3. Put all the pages into one user message, then append the text prompt as the last block.
4. Build the answer from the response's text blocks only.
5. Return the path beside the text.

```python
client = Anthropic()
MODEL_NAME = "claude-haiku-5-5"

def extract_info(pdf_path, haiku_prompt):
    base64_encoded_pngs = pdf_to_base64_pngs(pdf_path)
    messages = [
        {
            "role": "user",
            "content": [
                *[
                    {
                        "type": "image",
                        "source": {
                            "type": "base64",
                            "media_type": "image/png",
                            "data": base64_encoded_png,
                        },
                    }
                    for base64_encoded_png in base64_encoded_pngs
                ],
                {"type": "text", "text": haiku_prompt},
            ],
        }
    ]
    response = client.messages.create(model=MODEL_NAME, max_tokens=2048, messages=messages)
    return "".join(block.text for block in response.content if block.type == "text"), pdf_path
```

The `*` operator unpacks the image blocks into the `content` list ahead of the prompt. The argument `haiku_prompt` is the extraction instruction, which Claude Opus 5.5 writes in the recipe. Because `response.content` is a list of blocks, the `block.type == "text"` filter selects the ones to concatenate. The function's result is a two-item tuple of extracted text and `pdf_path`, so later code can tell which file each extraction came from.